**Articles on agents, retrieval, and prompting for Claude builders**

For reading about agents, www.anthropic.com hosts "Building effective agents", "Writing effective tools for agents", "Effective context engineering for AI agents", and "How we built our multi-agent research system". The same site carries "Contextual retrieval" for those interested in retrieval. Prompting is handled on a different domain, platform.claude.com, in the "Prompt engineering overview". This reading list comes from the Claude Platform page on Claude Academy, at academy.claude.com/products/platform.